`docker volume inspect` confirms that a session's volume exists before you export it from self-hosted Claude Managed Agents on Docker Compose. Each `/workspace` volume has the label `cma-server.workspace=true` and a name of the form `<project>-ws-<session-id>`, which supplies both variables below. The `&&` runs the export only if the inspection succeeds:

```bash
project=<project>
session=<session-id>
docker volume inspect "$project-ws-$session" >/dev/null &&
docker run --rm --pull never --user 0 --entrypoint tar \
  --mount "type=volume,source=$project-ws-$session,target=/workspace,readonly" \
  "$project-sandbox" -C /workspace -cf - . > "workspace-$session.tar"
```